**scVI model size by dataset size**

`scvi.model.SCVI` should be sized to the data, according to the scvi-tools troubleshooting guide in Anthropic's Bio-Research plugin (anthropics/knowledge-work-plugins), which lists this among its fixes for training that doesn't converge. Small data, under 10k cells, gets a smaller model with 10 latent dimensions, one layer and a dropout rate of 0.2. Large data, over 100k cells, can use a larger model with 30 latent dimensions and two layers.

```python
# Small data (<10k cells): smaller model
model = scvi.model.SCVI(adata, n_latent=10, n_layers=1, dropout_rate=0.2)

# Large data (>100k cells): can use larger model
model = scvi.model.SCVI(adata, n_latent=30, n_layers=2)
```